The orzecznictwo skill, part of the Lawtern plugin for Claude, researches case law from Polish courts, the Court of Justice of the EU (TSUE in Polish) and the European Court of Human Rights (ETPCz). Its listed uses are gathering material for a pleading, establishing the state of case law, finding arguments for and against a thesis, summarising a judgment and checking case reference numbers. Lawtern's listing says its answers are informational, not legal advice.